A two-person studio building a recipe planning app has just chosen Claude Platform on AWS and wants everything in Terraform from day one. The developer hits a circular problem: the provider settings ask for a workspace ID, yet he hasn't made a workspace.

The first workspace is created by hand in the AWS Console. On Claude Platform on AWS, the Anthropic Terraform provider requires `workspace_id` in its block, so he needs an ID before he can complete it. The order is:

1. Create the first workspace in the AWS Console.
2. Copy its ID into `workspace_id`.
3. Set `aws_region` to the AWS region of that same workspace.

```hcl
provider "anthropic" {
  platform       = "aws"
  aws_region     = "us-west-2"
  aws_account_id = "123456789012"
  workspace_id   = "wrkspc_01AbCdEf23GhIj"
}
```

Here `us-west-2` is correct only if the workspace is in that region.